**`settings.json` and unrecognized hook event names in Claude Code**

`settings.json` handling became more resilient in Claude Code 2.1.101, released April 10, 2026. Before that version, a hook event name that Claude Code didn't recognize caused the entire file to be ignored. After the improvement, an unrecognized hook event name no longer had that effect on the file.